**How to get a correctly defined MCP server to provide tools in Claude Code**

An MCP server supplies tools to Claude Code, but a valid definition doesn't guarantee that those tools arrive. Run `/mcp` in a session, read the server's status, and follow the matching procedure.

**Status: pending approval**

Project-scoped servers, the ones defined in `.mcp.json`, can require a one-time approval in an interactive terminal session.

1. Restart Claude Code.
2. Approve the server when asked.

If you rejected the server at an earlier prompt, clear that choice first, then restart and approve:

```bash
claude mcp reset-project-choices
```

**Status: failed**

The server didn't start. Inspect its `command` and `args` values for relative file paths, a frequent cause of this status. Claude Code resolves such paths against the directory you launched it from, not against the folder holding `.mcp.json`. A path that is correct relative to the config file can therefore point nowhere when you launch from another directory.

**Status: connected, with zero tools**

The server started successfully but isn't returning a tool list.

1. Select **Reconnect** from `/mcp`.
2. If the count is still zero, launch with MCP debugging:

```bash
claude --debug=mcp
```

3. Open the debug log at `~/.claude/debug/<session-id>.txt` and read what the server wrote to stderr.